**Q: I'm the owner of a Team organization and I'm thinking about switching off the unified chat and Cowork experience for now. What happens to the usage numbers?**

Usage recorded while the new unified Claude experience was on keeps its Chat and Cowork unified label in your reports, and it isn't redistributed. New usage after you turn the experience off goes back to being reported under Chat and under Cowork. The switch is Chat and Cowork unified in Organization settings > Capabilities. Keep the deadline in mind: on February 1, 2027, the separate chat and Cowork experience ends and the organization moves to unified Claude. That date doesn't apply to organizations with zero data retention.